With no engineers free this month, the customer-success lead at a restaurant-ordering platform hoped to export a spreadsheet of customers who qualify for Anthropic's safeguards program. She can't find a button for it anywhere.

The button doesn't exist. The Claude Console has no download for the eligibility list of Enterprise Frontier Safeguards (EFS), the program that her platform offers to its customers. On Claude Platform, the list is downloaded with the API.

A platform that can't use the API has another route. She can ask her Anthropic account team for the list, and for each new version as well. The account team sends every version as a CSV file together with that version's ID. This applies to platforms that receive the list; a platform whose customers apply to Anthropic directly doesn't get it.